A business school student is writing a paper on startups that changed direction when generative AI arrived. She has found a company known for a Claude-powered sales assistant and is surprised to see older references to it as a slide-making tool. She needs its origin straight.

The company is Tome, and both descriptions are accurate. Anthropic's case study explains that Tome started as a presentation software company, offering an alternative to PowerPoint and Google Slides. As generative AI emerged, Tome incorporated AI features into that product, such as automatically generating slideshows. The case study credits these features with driving strong user growth. The move into sales enablement, meaning tools that help reps sell, came after this presentation phase.